For the third month in a row, a university's admissions group has asked the IT office for a higher Claude spending limit, and the administrator cannot tell whether to push back. On Claude Enterprise, a repeated raise on the same group's spend cap has two possible meanings. Usage may be growing. Or the cap may have been set below what members actually need, in which case it blocks real work and does not reduce the underlying spend. Her review has to establish which is happening, because the remedies differ. When usage is the symptom, she adjusts the settings, such as the default model or the effort level a role can use. When the cap itself is the problem, she re-bases it to match what the group needs.